The Claude API and Claude Models on Google Cloud (Anthropic managed) share one availability list for mid-conversation system messages, the feature for adding system instructions after a conversation begins. Both the Messages API and Managed Agents offer it on these 13 models:

- Claude Fable 5, 5.1 and 5.2
- Claude Mythos 5, 5.1 and 5.2
- Claude Opus 4.8, 5, 5.5 and 5.6
- Claude Sonnet 5.5 and 5.6
- Claude Haiku 5.5